**Q: I just added FXMacroData to Claude and want to make sure it's hooked up before I ask anything serious. I think there's a built-in command for testing that. Is there?**

Yes, there is. The FXMacroData plugin for Claude provides this slash command:

```
/connection-check
```

It checks two things: the hosted FXMacroData connection and the no-key USD catalogue. The Claude marketplace listing words it as "Check the hosted FXMacroData connection and no-key USD catalogue". The plugin's connector, named Fxmacrodata, connects to `mcp.fxmacrodata.com`. Of the plugin's six slash commands, `/connection-check` is the one concerned with the connection itself; the other five handle research tasks such as briefs and release reviews.